**Since Stewdio shows up in the Claude marketplace, Anthropic has confirmed that its tools work properly and will stay the same, hasn't it?**

No. The Stewdio listing carries a warning that says otherwise: "Only use plugins from developers you trust. Anthropic does not control which tools developers make available and cannot verify that they will work as intended or that they won't change." That covers three points. Anthropic does not decide which tools the developer of a plugin such as Stewdio offers, it cannot verify that those tools behave as intended, and it cannot verify that they will remain as they are. Before adding Stewdio, the plugin for making motion graphics and animations with Claude, the warning asks you to judge whether you trust its developer.